**A long pause after the first query**

Waiting as much as 30 seconds for an opening answer can look like a hang, but with the Ruby client from the Model Context Protocol (MCP) "Build an MCP client" tutorial it is expected. Leave the process running instead of stopping it. Three activities account for the wait: server initialization, Claude's processing of the query, and tool execution. Later queries in `client.rb` usually come back more quickly than this initial one.